**A colleague runs the MCP tunnels setup binary in a Kubernetes pod with no `--output`, so I figured I could skip it on my Compose host too. Right?**

No, that shortcut depends on the pod. When `setup init` or `setup renew-cert` runs inside a Kubernetes pod, the destination is auto-detected and defaults to `k8s-secret:mcp-tunnel`. Anywhere else, `--output` is required for both commands. It accepts two forms: `dir:/path` for a directory, and `k8s-secret:NAME` for a Kubernetes secret. On your Compose host, a directory destination would be written like this:

```bash
docker compose run --rm setup renew-cert --output=dir:/path
```

The Helm chart sets its own value, `k8s-secret:<release>`. All of this concerns MCP tunnels on Claude Platform, which are in research preview.